A staffing agency's release bot publishes a candidate-briefing add-on for Claude, and the developer wants it to post the stored description in team chat right afterwards. She gave the bot publishing permission only, assuming that it could see what it had just sent.

On Claude Platform this job belongs to the Plugins API, where a plugin is a package that extends Claude for an organization's members. The `write:plugins` scope covers every `POST` and `DELETE` endpoint plus marketplace validation, and it grants no reads. Fetching the plugin with `GET /v1/organizations/plugins/{plugin_id}` needs `read:plugins`. One Enterprise Admin API key can carry several scopes, so the bot should use a key holding both.

The API serves Claude Enterprise organizations only. Claude Console organizations and those with HIPAA readiness enabled cannot use it.